Suppose you want to take over one GitHub pull request yourself and have Claude Code's agent, PR Steward, stop pushing fixes to it. Two actions halt the agent on that pull request alone. You can post a comment that reads `@claude stop`, or you can take off the label that PR Steward keeps on a pull request while watching it, which is `claude-pr-steward-watching`.